**Q: I leave Claude's effort as high as it goes, since more can only help. Any downside besides speed?**

More effort can hurt the result when it exceeds what the task needs. In Claude Chat and Cowork, watch for three signs that the effort setting is too high:

- Responses become more verbose without improving in quality.
- The scope expands past what you asked for.
- Claude reaches a correct answer, continues verifying and talks itself out of it.

When you see any of these, turn the effort down and check whether the problems are fixed. Higher effort also uses more tokens, the units your claude.ai usage limit is measured in, so an oversized setting spends more of your limit per task.